**Most of our teams should share freely in Claude Enterprise, but we want one group on an approve-first rule, where nothing they build gets shared until it's signed off. Is that only a policy thing?**

The product can carry part of it. A custom role can switch off skill sharing and project sharing for the members of a single group, while the rest of the organization keeps a looser posture (your rule for who may create, share, and scale customizations). This covers only part of an approve-first rule. You can also enforce such a rule through a named reviewer for that group and your own policy, and add the custom role if you want the settings to back it up.